Pressing `d` while viewing a Claude Managed Agents session in the Console shows or hides a side panel. That panel divides its information across five tabs: **Session**, **Events**, **Tools**, **Resources** and **Threads**. Its name is the Inspector, and it is part of the session viewer found under **Managed Agents** -> **Sessions**, which only Developers and Admins can access.